**The `created_by` field of an `APIKey` object**

`created_by` on a Claude API `APIKey` object identifies the actor that created the API key. It holds an `id` and a `type`, where `type` is `"user"` or `"service_account"`. The field is `null` when the creator is not recorded, which is the case for legacy, workload-identity-federated or system-created keys.

```json
"created_by": {
  "id": "user_01WxYzAbCdEfGhJkMnPqRsTu",
  "type": "user"
}
```